**Who wrote the instructions that a run thread starts from?**

They come from the workflow: in Claude Managed Agents (beta), the primary thread's agent writes this program and the server runs it. A client watching only the primary stream won't see the instructions, so it has to read the run thread itself. Expect the primary thread's ID as the sending thread (`from_session_thread_id`) and no value for `from_agent_name`. The wording isn't guaranteed by the API and should not be parsed. The event to look for is that thread's first `agent.thread_message_received`.